# What Claude Platform on AWS means for Claude Desktop on 3P

Claude Desktop on 3P is the Claude Desktop app set up to use a third-party inference provider. One provider it supports is Claude Platform on AWS, which is the Claude API, operated by Anthropic and billed through your AWS account. An organization that holds a Claude Platform on AWS workspace can connect the desktop app to that workspace.

Although the bill arrives through AWS, Anthropic receives the data. Users' conversations are sent to Anthropic, and Anthropic's Commercial Terms of Service govern them. Two kinds of organization therefore belong on a different deployment. One that needs AWS to be the sole data processor should deploy Claude Desktop on 3P with Amazon Bedrock. One that buys the Claude API directly from Anthropic should use the Claude API deployment.

Health data carries a firm limit. Anthropic's business associate agreement (BAA) doesn't cover Claude Desktop on Claude Platform on AWS, and it doesn't cover Claude Models on Google Cloud (Anthropic managed) either. Enabling HIPAA readiness doesn't change that. Protected health information (PHI) must stay out of sessions that use these two providers.

The workspace's AWS region is easy to misread. It determines the address that Claude Desktop calls, and it does not determine where inference runs. Location of inference is controlled by a separate workspace setting, the default inference geography. To keep inference in the United States on Claude 4.6 and later models, set the default inference geography to `us` and allow only `us`.